The `/write-query` skill in Anthropic's Data Analyst plugin tells Claude to ask which SQL dialect the user works in, if that is not already known, and to remember the answer for future queries in the same session. The listed options are PostgreSQL (including Aurora, RDS, Supabase and Neon), Snowflake, BigQuery, Redshift, Databricks SQL, MySQL (including Aurora MySQL and PlanetScale), SQL Server, DuckDB, SQLite, and Other. For Other, Claude is to ask for specifics.